Tomás is writing his thesis with Claude on the free plan and rations his messages carefully. He has a question about his account, but he keeps putting it off and searching forums instead, afraid that a long back-and-forth with a help bot would use up the allowance he needs for his chapters.

He can ask without that worry. Fin, Anthropic's AI support bot in the support messenger, is available to free Claude users, and chatting with it does not impact Claude usage limits or spend limits.

To start, Tomás logs in to his Claude.ai account, clicks his initials or name in the lower left corner, selects "Help," and then selects "Get help." The messenger lets him search help resources or chat with Fin. While logged in, he can also open it from the icon in the lower right corner of any Help Center page.